**Q: One HTTP wrapper in our codebase will call the Safety Cases API on the Claude API, AWS, and Google Cloud. Is any header common to all three?**

Yes, `anthropic-version`. Every request to the beta Safety Cases API must carry it, whether the request goes to the Claude API, Claude Platform on AWS, or Claude Models on Google Cloud (Anthropic managed). That covers listing cases, reading one, and responding, so set the header once in the shared part of your wrapper.

Authentication is what varies and belongs in per-platform code: a Console Admin API key on Claude Platform, AWS credentials on AWS, and Google Cloud credentials on Google Cloud. On AWS you can leave out `anthropic-workspace-id`, but not `anthropic-version`.